A general counsel at a mid-sized manufacturer fields the same kind of request every week: a colleague wants to know what a signed agreement says, and someone on her team has to dig through stored contracts to find it. She also wants a way to keep track of what the company has promised to do under those agreements. Her company keeps its contracts in Ironclad, so she looks for something that connects Claude to them.

The Claude marketplace lists a plugin for this called Ironclad Contracts, at claude.com/marketplace/plugins/ironclad. Its description covers both of her needs: plain-language search, meant to get contract answers faster, and management of contractual obligations. The listing page carries an "Add to Claude" button, which opens in a new tab.